An interview-practice app summarizes its chat after a fixed number of messages. Short answers trigger summaries too soon and rambling ones too late, and sometimes a second summary starts before the first has returned.

For background compaction, the Claude Platform beta (header `compact-2026-09-04`, select models) that summarizes while the chat continues, token usage makes a better trigger. In the Python SDK:

```python
conversation_tokens = response.usage.input_tokens + response.usage.output_tokens
should_compact = conversation_tokens > COMPACT_AT_TOKENS and pending is None
```

`response` is Claude's latest reply. Output tokens are added because the next request will send that reply as part of the history. `COMPACT_AT_TOKENS` is the app's own threshold, set near its real input budget. `pending` holds the in-flight compaction request, if any. Requiring `pending is None` blocks overlapping summaries, since a new compaction request must not start until the previous one has been swapped in or has failed.